**Design note: running custom tools for a Managed Agents session**

*Context.* Our service will use Managed Agents on the Claude API. Sessions will issue custom tool calls, meaning calls to tools that we implement ourselves, and something on our side has to execute them.

*Who owns the loop.* With the Messages API, the SDK tool runner handles the agentic loop: it runs tools when Claude calls them, handles the request/response cycle and manages conversation state. Managed Agents divides the work differently. The session itself runs the agent loop. The SDK's part is a session tool runner, whose job is to run our tools for the session's custom tool calls.

*Language.* The session tool runner is available in three SDKs: Python, TypeScript and Go. The team works in both Go and Java. Java has a tool runner, but it is not among the SDKs named as having the session tool runner, so we will write the tool-executing component in Go.

*Platform.* Tool runner support for Managed Agents is listed for the Claude API and for Claude Platform on AWS. On both it is in beta and covers all models, alongside beta support for the Messages API. If we later move to AWS, Claude Platform on AWS is the option that lists Managed Agents support.

*Maturity.* The tool runner is in beta on every model, so selecting a different Claude model would not give us a non-beta version. We record this as a beta dependency.

*Decision.* We will use the Go SDK's session tool runner on the Claude API, with the agent loop left to the session.